**Block a prompt from being sent, Claude Code mod. How?**

Return `{ drop: 'the reason' }` from a `prompt.submit` hook, without calling `next`:

```javascript
on('prompt.submit', async ($, e, next) => {
  if (e.text.includes('TODO')) return { drop: 'Finish the TODO in your prompt first' }
  return next(e)
})
```

The user gets the text back in the prompt input and sees `Prompt dropped by a hook:` followed by your reason.

Some prompts still get through. Returning `drop` after `next(e)` has let the prompt pass makes the hook fail, so decide before calling `next`. A hook that throws or times out before calling `next` is skipped; add a `.catch` handler to stop the prompt in that case. The hook also doesn't run for the `/command` of a skill with `context: fork`.